An internal FAQ at a museum-audio-guide company is about to state that Claude Code "keeps nothing at all." The developer writing it knows the organization has a no-storage arrangement with Anthropic, and also knows the team switched on the setting that tracks how much everyone uses the tool.

That sentence needs a qualifier. The arrangement, zero data retention (ZDR), prevents prompts and responses from being stored at rest after the response is returned, except where needed to comply with law or combat misuse. The tracking setting is metrics logging in Claude Code. When metrics logging is enabled, productivity data such as usage statistics is exempted from ZDR and may be retained.

An accurate FAQ entry describes ZDR as applying to prompts and responses, notes the legal and misuse exceptions, and adds that productivity data may be kept because metrics logging is on.